**The `name` parameter on the Agent tool call**

`name` is a parameter that Claude can pass on the Agent tool call in Claude Code when the session was started with agent teams enabled. It gives the subagent a name, and Claude may do this on its own, without asking you first. A named subagent is addressable: Claude can message it or resume it by that name after it finishes.